The content rewrite guide in the seo-ai-visibility skill (Anthropic's small-business plugin) defines a quotable passage as "a specific, checkable fact in a complete sentence." Its examples pair concrete lines with vague ones: "Tune-ups start at USD 89 and take about an hour." replaces "Competitive pricing on our comprehensive service." Likewise, "Family-owned since 2009. NJ HVACR license 19HC00123400." replaces "Decades of trusted experience." The guide calls adjectives unquotable, since they say nothing that a machine can verify or a customer can act on.